**`unsetOptionCount`**

`unsetOptionCount` is a value in the result that Claude Code returns for a plugin install run with the `--json` flag. It reports how many of the plugin's `userConfig` options are not yet set. Claude Code 2.1.323, released November 12, 2026, added it to the output of this command:

```
claude plugin install --json
```